A lab results portal already uses Claude in Microsoft Foundry under HIPAA readiness, Anthropic's arrangement for protected health information (PHI). One of its developers is debugging a parser that fails on certain records. She uses Claude Code through Microsoft Foundry and considers pasting a real patient's failing record into the session, reasoning that the company is already covered.

That session is outside the coverage. HIPAA readiness doesn't cover Claude Code through Microsoft Foundry, so PHI has to stay out of those sessions. She can reproduce the bug with a made-up record that has the same structure and give Claude Code that one.

Claude Code on Foundry is only one of the exclusions. Before the portal sends PHI in any new way, the team should read Anthropic's list of what HIPAA readiness does not cover.